# Design sketch: a tool activity ledger in Go

An operations team wants one row per tool call made in Claude Managed Agents (beta), to see which tools their agent uses. The service is written in Go.

**Opening a row.** Three event types begin a call. `agent.tool_use` covers prebuilt tools such as bash and file operations, `agent.mcp_tool_use` covers MCP server tools, and `agent.custom_tool_use` covers the team's own tools.

**Closing a row.** The first two have matching agent events, `agent.tool_result` and `agent.mcp_tool_result`. A custom call is closed by the service's own reply, `user.custom_tool_result`, which it sends if the call is allowed.

**Permission columns.** `agent.tool_use` and `agent.mcp_tool_use` carry `evaluated_permission` and usually `evaluation`, which show how the call was evaluated. The second column is nullable because the field is not always present. Where a permission policy demands confirmation for an agent, MCP, or custom tool call, the ledger also stores the approval or denial sent in `user.tool_confirmation`.

**Trouble column.** `session.error` marks an error during processing, and its typed `error` object includes `retry_status`. A `session.status_rescheduled` or `session.thread_status_rescheduled` event is noted as an automatic retry after a transient error, for the session or for one thread.

**Field spellings.** The Go SDK capitalizes names, and a planned Java reporting job uses other forms:

| Field | Go and C# | Java | PHP |
| --- | --- | --- | --- |
| `evaluated_permission` | `EvaluatedPermission` | `evaluatedPermission` | `evaluatedPermission` |
| `retry_status` | `RetryStatus` | `retryStatus` | `retryStatus` |
| `stop_reason` | `StopReason` | `stopReason` | `stopReason` |
| `workflow_run_id` | `WorkflowRunID` | `workflowRunId` | `workflowRunID` |